Searching `gateway.yaml` options for a way to let the proxy handle name lookups, Aisha, an IT administrator at an architecture practice, finds no such field. That is deliberate. The Claude apps gateway turns on proxy-only egress (v2.1.277 or later), which sends hostnames to the forward proxy unresolved, through an environment variable, so nothing in the file can relax the gateway's address check.

She sets it next to the proxy variables in the gateway's environment:

```bash
export HTTPS_PROXY=http://proxy.corp.example.com:3128
export NO_PROXY=
export no_proxy=
export CLAUDE_GATEWAY_PROXY_IS_EGRESS_BOUNDARY=1
```

The two empty values matter because the mode stays off when either list has entries, and `CLAUDE_GATEWAY_ALLOW_LOOPBACK` must not be turned on. Aisha should use the mode only with a proxy whose allowlist is at least as strict as the gateway's own check.